Three tickets sit on the roadmap of a Spanish conversation-practice app: send small talk to a cheaper Claude model, keep lessons running on a fallback when the primary model is unavailable, and upgrade sessions that began on Claude Opus 5 to Claude Fable 5.1. The product manager treats them as unrelated.

On the Claude API they share one mechanism. Each makes a single conversation use more than one model, which brings in the model check on replayed `thinking` blocks, the reasoning from earlier turns. The API asks whether the model now answering reads blocks from the model that produced them.

As of 2026-09-03 no switch fails the request, so each ticket should state what happens to the reasoning. The upgrade to Claude Fable 5.1 keeps Claude Opus 5's blocks. Routing or falling back from Claude Fable 5.1 to Claude Opus 5 drops Claude Fable 5.1's blocks for that request only.